**`io.modelcontextprotocol/protocolVersion` in MCP requests**

`io.modelcontextprotocol/protocolVersion` is the key through which a Model Context Protocol (MCP) request declares the protocol version it is using. In MCP version `2026-07-28`, every request includes this key in its `_meta` field:

```json
"_meta": {
  "io.modelcontextprotocol/protocolVersion": "2026-07-28"
}
```

The server then accepts or rejects each request independently of the others.